Claude Fable 5.1's rate card lists five prices, each per million tokens (MTok):

| Usage | Price / MTok |
| :-- | :-- |
| Input | $10 |
| Output | $50 |
| 5-minute cache write | $12.50 |
| 1-hour cache write | $20 |
| Cache read | $0.25 |

The three cache rows apply to prompt caching and are specific to this model's pricing. The Batch API applies a 50% discount to input and output, which brings Claude Fable 5.1 to $5 per million input tokens and $25 per million output tokens.